# Tool use and Java classes in the Anthropic Java SDK

Tool use connects Claude's responses to external tools and functions. With it, a response need not be plain text: where appropriate, the model can output instructions for calling a tool, together with the parameters for that call. The developer describes each tool with a JSON schema, and those schemas are what the model relies on to determine when a tool applies and how to call it.

The feature also has a "strict" mode. Under strict mode, the JSON that the model outputs follows the JSON schema supplied in the input parameters.

## Deriving a tool from a class

The Anthropic Java SDK can build a tool definition from the structure of an arbitrary Java class, following two rules:

- The tool's name is the class name converted to snake case.
- The tool's parameters come from the class's fields.

```java
@JsonClassDescription("Get the weather in a given location")
static class GetWeather {

    @JsonPropertyDescription("The city and state, e.g. San Francisco, CA")
    public String location;
}
```

This class becomes a tool named `get_weather` with a parameter `location`. The two annotations come from `com.fasterxml.jackson.annotation`. The class is added to a request with `MessageCreateParams.Builder.addTool(Class<T>)`.

## Where the class may be declared

The `static` modifier in the example is required for a nested class. A tool class has to be either top-level or a `static` nested class. The SDK turns tool inputs into instances of the class using Jackson Databind (`com.fasterxml.jackson.databind`), and that library is unable to instantiate non-static inner classes.